**Q: A `session.error` about credentials just appeared on one thread of my workflow run, so I marked the whole run as dead. Then it kept emitting events. Why?**

**A:** The run hadn't ended. In Claude Managed Agents (beta), a failure of something the session depends on, such as the model, an MCP server or credentials, arrives as `session.error` on the failing thread's stream. That event doesn't end a dynamic workflow run by itself.

Two things must both happen for it to end the run: the failure makes one of the run's threads fail, and the workflow lets that thread failure end the run. The run then finishes with `result.error.type` set to `program_error`. Record the `session.error`, but keep tracking the run until its `workflow_run.status_ended` event arrives.